Simon Last, a co-founder quoted on Anthropic's Claude Code product page, described a shift in how his team works: "Claude Code is moving our team up a level: we decide what needs to happen, and smooth the process so it can build and verify end-to-end." He also said that a big part of his job now is keeping as many instances of Claude Code busy as possible.